A translation agency lets project managers pick any Claude model, and every request repeats the client's glossary. The billing script needs a lookup for how much cheaper the repeated text is, and the first draft groups models by family name.

With prompt caching, retrieving stored content is a cache hit, priced as a multiple of the model's base input price. The tiers follow the model version, so family names mislead:

| Multiplier | Models |
| --- | --- |
| 0.025x | Claude Fable 5.2, Mythos 5.2, Fable 5.1, Mythos 5.1 |
| 0.05x | Claude Opus 5.6, Opus 5.5, Sonnet 5.6, Sonnet 5.5 |
| 0.1x | All other models |

Claude Fable 5, Opus 5 and Sonnet 5 belong in the 0.1x tier. Fable 5 and Fable 5.1 share a $10 base input price per million tokens, yet their hits cost $1 and $0.25.